**Q: Weird one: the environment list in my Claude Desktop Code tab has several local and SSH entries that I never made. Did something go wrong?**

Nothing went wrong. Desktop created them for you. The first time you open the Code tab in its current layout, Desktop makes up to eight saved environments, drawn from the local and SSH folders you used most in the last month. A saved environment is an entry in the environment selector that records where Claude runs and, for local and SSH, which folders it works in.

You can edit or delete them. Hover over an entry and click the gear icon to edit it, and click **Delete environment** in **Edit environment** to remove it.